Stage managers at a community theater dictate lighting changes to an assistant, and the console applies one cue at a time. The developer wrote "only one action per reply" in the prompt and added code that discards extra requests.

The Claude Messages API has a setting for this. Calling several tools in one response, known as parallel tool use, is something Claude might do by default. Setting `disable_parallel_tool_use: true` turns it off. The flag belongs inside the `tool_choice` object, the parameter that controls whether Claude calls a tool:

```json
{
  "tool_choice": { "type": "auto", "disable_parallel_tool_use": true }
}
```

With the `auto` type, Claude then makes at most one tool call in each response. "At most one" includes zero, because `auto` still lets Claude answer without a tool. The console code should therefore check whether a `tool_use` block is present before applying a cue.